A community garden coordinator built a task tracker in Claude and has been filling it with real chores and notes for months. Other gardens have asked to see it, so he plans to add the artifact to his Claude profile, a beta feature where adding artifacts is available on Ultra plans.

He should read through the saved entries first. When an artifact on a profile saves data, anyone signed in to Claude can see its shared data, and that may include data the page doesn't show. They see the data as it is now, so he needs to check before adding the tracker and again whenever he saves more. People who aren't signed in don't see the data. If another coordinator makes a copy, that copy starts with no saved data.